**Sessions in Claude Managed Agents can be deleted, so their threads can be too, correct? I also need to follow one thread's events.**

Threads differ from sessions on that point: a session thread has no delete method, only archive. The beta methods in Python and TypeScript, under `client.beta`, are `sessions.threads.list`, `retrieve` and `archive`.

A thread's events have their own nested resource with two methods, `sessions.threads.events.list` and `sessions.threads.events.stream`. Use the second to follow a thread's events as a stream.

In Go, under `client.Beta`, the thread methods are `Sessions.Threads.List`, `Get` and `Archive`, and the event methods are `Sessions.Threads.Events.List` and `StreamEvents`. Go spells the streaming call `StreamEvents` rather than `Stream`.